**How to run a head-to-head test before changing Claude models**

Suppose an internal developer tool runs on Claude Sonnet 5.6 and someone proposes moving it to Claude Opus 5.6. These steps settle the question with evidence, and they apply to any upgrade or change between Claude models.

1. **Describe the work and match it to each model's strengths.** Claude Sonnet 5.6 is the suggested start when you need speed and capability for well-scoped coding, agent, and enterprise workloads. Examples are bug fixes, targeted code generation, data analysis, content creation, visual understanding, and agentic tool use. Claude Opus 5.6 (`claude-opus-5-6`) is the suggested start for complex agentic coding and enterprise work: large-scale refactoring, complex systems engineering, multihour autonomous coding agents, vision-heavy workflows, and computer use.
2. **Build benchmark tests for your use case.** A good evaluation set is the most important step in the whole process.
3. **Feed the models your actual prompts and data.** For the developer tool, use the bug reports and code that it really handles.
4. **Score the models on three measures.** Compare the accuracy of responses, the response quality, and the handling of edge cases.
5. **Weigh performance against cost.** Decide whether any gain that you measured justifies the difference in spending.
6. **Check for breaking changes.** Before existing code moves to Claude Opus 5.6, read the migration guides for that model. The same advice holds for Claude Fable 5.2 and Claude Mythos 5.2.
7. **Check data retention if it applies to you.** An organization with a zero data retention (ZDR) arrangement should look at the model's data retention requirements before using it, which includes using it in the test.

If the tool mostly fixes isolated bugs, its work fits the Claude Sonnet 5.6 description. If it has grown into refactoring whole codebases, it fits Claude Opus 5.6.